A smart-lock manufacturer wants an assistant to start inspecting login code the moment a merge lands. Occasionally the webhook handler times out after opening a run but before sending the instruction, leaving a run with nothing to do.

Claude Managed Agents (beta) can take the instruction in the CreateSession body itself. `initial_events` sends events at creation and starts the agent loop in the same call:

```json
{
  "agent": "agent_abc123",
  "environment_id": "env_abc123",
  "async_tools": { "type": "enabled" },
  "title": "Post-merge check",
  "initial_events": [
    { "type": "user.message", "content": [{ "type": "text", "text": "Review the auth module." }] }
  ],
  "metadata": { "trigger": "merge" }
}
```

The array is optional and holds at most 50 events. Only `user.message` and `user.define_outcome` are accepted, and validation is all-or-nothing. The same body can carry `async_tools` set to enabled, an optional `title` string and `metadata` key-value pairs, as shown.